An engineering manager receives scan reports for several repositories and wants to know where to look for the same information each time. Reports from the Claude Security plugin for Claude Code, saved as `CLAUDE-SECURITY-RESULTS.md`, follow one fixed outline set by the plugin's report spec:

```markdown
# Claude Security results
## Coverage
## Findings
## What was verified
```

Directly under the top heading sits a single paragraph. It says what was scanned (path, revision, mode and scope), when the scan ran, at what effort, and the headline result: how many findings at what severities, or that there were none. Coverage then states what was and was not examined, Findings lists each issue, and What was verified describes the pipeline and the verification status. The manager can get the overall result from that first paragraph alone.